**Emptied `data/`? Check the certificate slots first**

Suppose an operator attaches a Docker Compose host with an empty `data/` folder to an existing Claude Platform MCP tunnel that already has two active certificates. Setup needs to register a new CA there, and no slot is free, so one certificate has to be revoked in the Claude Console beforehand. Changing `TUNNEL_ID` also leads to a new CA and the same check. In every other case `setup init` reuses the stored CA. The rule at work is the cap of two active certificates. MCP tunnels are in research preview.